**From a user's question to an answer built on tool output**

A user asks for the current time in an application that uses the Claude API, and answering requires a tool. Claude replies with a tool use block asking for `get_current_datetime` to be run. The developer's code executes that function, then sends Claude a follow-up request with the tool result. Claude finishes by giving its final answer based on the output. Question, tool use block, execution, follow-up request and final answer are the five steps of the complete tool use workflow.